The substitution `$(ant auth print-credentials --access-token)`, written inside a `curl` header, obtains the `ant` CLI's access token at the moment the request is made. The shell runs the inner command, which refreshes the active profile's token if it is expired or near expiry, and puts the printed value into the header for the Claude API:

```bash
-H "Authorization: Bearer $(ant auth print-credentials --access-token)"
```

This depends on an existing `ant auth login` session. In CI, use Workload Identity Federation.